# From Alert to Pull Request: Claude Tag at Carvana

A production alert at Carvana, a large North American online car retailer, used to wait until an engineer picked it up. According to Anthropic's customer case study, Claude Tag, an AI teammate that works in Slack, can now begin investigating as soon as the alert arrives there. It identifies the team that owns the affected code and posts a root-cause analysis, an explanation of why the problem occurred, in that team's preferred format. This happens before an engineer starts working through the issue by hand.

Slack is the common entry point. The retail science, verification, and wholesale platform teams all get their initial alerts there, and Claude Tag monitors the channels where production monitoring warnings appear. Alex Devkar, SVP of Engineering and Analytics, summarized the path: "Our teams are using Claude Tag to move from a production alert in Slack to investigation, a pull request, human review, and ultimately resolution."

The retail science team shows the flow in detail. It runs on a standing prompt and a fixed format for root-cause write-ups. Claude Tag picked that format up once, from a single prompt, and had kept to it since. It works out who owns the broken code and tags them, and engineers ask it to open the pull request directly from its analysis, so a bug fix becomes one more message in the same thread.

The case study attached two numbers to this work. Alerts in the retail science channel dropped 56% after Claude Tag began resolving the root causes behind them. The wholesale platform team got answers 65% faster in triage because Claude Tag checked tickets and code itself.